**Where do the public keys for checking checkpoint signatures come from, and will a new one surprise me?**

They are served in-band: the verifier keys endpoint of the Access Transparency transparency log (beta, part of the Compliance API) returns the public keys that sign checkpoints, the signed statements committing to your log's contents. In a planned key rotation, Anthropic adds the new key to that list before the key starts signing, so it is already listed by the time a checkpoint bears its signature. Earlier keys stay on the list afterward, which means checkpoints you already hold continue to verify. This describes planned rotations. To establish that a checkpoint came from Anthropic's log, confirm that its signing key appears in Anthropic's published key fingerprints.